Connectors in Claude Cowork link Cowork to the systems a person already uses, so it can work with them directly. They are set up by navigating to Customize → Connectors in Cowork. Permissions and access remain under the user's control. Figma, GitHub and Google Drive are examples of connectors, and all three can be used when building a clickable HTML prototype, with Google Drive being optional.